**Enabling, guiding and following workflow runs**

Letting a Claude Managed Agents agent launch workflow runs, which are background executions of a program that runs many agents and combines their results, involves three parts. Guidance goes in the system prompt, where you say when a run should start. Monitoring happens on the session's event stream, through events matching `workflow_run.*`. The switch itself is this value:

```json
{"type": "multiagent_20261001", "workflows": {"type": "enabled"}}
```

Assign it to the agent's `multiagent` field to enable dynamic workflows, which are in beta under the `managed-agents-2026-04-01` header.